Because DeBank and TRES Finance label chains differently, matching balances per chain needs a lookup between the two. The TRES platform ETHEREUM corresponds to DeBank's `eth`, ARBITRUM to `arb`, OPTIMISM to `op`, POLYGON to `matic`, BASE to `base`, BNB (Binance) to `bsc` and AVALANCHE to `avax`. FANTOM pairs with `ftm`, GNOSIS with `xdai`, ZKSYNC with `era`, CELO with `celo`, LINEA with `linea`, SCROLL with `scrl` and MOONBEAM with `mnt`. These fourteen pairs form the chain ID mapping in tres-asset-balance-validation, a skill of the TRES Finance plugin for Claude Code.